Preparing a budget request, a head of analytics at a manufacturer needs one concrete figure showing how much time an AI assistant can save on building complex data flows. Anthropic's Matillion case study offers one. Sophisticated data transformations that took a Matillion customer 40 hours took 1 hour with Maia, Matillion's Claude-powered AI assistant. The case study presents this as 40x faster pipeline creation. The figure comes from one customer's experience with sophisticated transformations, so his slide should say so and not present it as an average across all customers. A fair line for the slide reads: per Anthropic's case study, one Matillion customer's transformation work fell from 40 hours to 1 hour with Maia.